**What does a tunnel certificate entry look like?**

*Before I call the Claude API to list a tunnel's certificates, I'd like to know what each entry contains. Will I see an expiry date or a fingerprint?*

Both appear. In the example 200 response for `GET /v1/tunnels/{tunnel_id}/certificates`, each object in the `data` array has seven fields: `id`, `archived_at`, `created_at`, `expires_at`, `fingerprint`, `tunnel_id` and `type`, with `type` set to `"tunnel_certificate"`. With placeholder values, an entry looks like this:

```json
{
  "id": "id",
  "archived_at": "2019-12-27T18:11:19.117Z",
  "created_at": "2019-12-27T18:11:19.117Z",
  "expires_at": "2019-12-27T18:11:19.117Z",
  "fingerprint": "fingerprint",
  "tunnel_id": "tunnel_id",
  "type": "tunnel_certificate"
}
```

This List Tunnel Certificates endpoint sits in the Tunnels API, a research preview that requires `anthropic-beta: mcp-tunnels-2026-06-22` and may change without a deprecation period.